Pilot measurements, taken while modernizing a small part of a codebase, show where to optimize an agentic workflow for cost, according to Anthropic's "How to prepare for AI-driven code modernization projects." Teams find the parts of the workflow that consumed the most tokens and consider how to make them more efficient. Compute-heavy verification signals move behind cheaper gates, running only once easier checks have passed. The guide adds that Claude, given access to both the workflow and the pilot data, can do much of this analysis with the team.